**I wrote `BetaDeletedClaudeTagSlackChannel` as the return type for deleting a Claude Tag Slack channel in Rust, copying the pattern from webhooks. Why doesn't it match?**

The words come in a different order for this resource. In the Anthropic Rust SDK, the beta method `client.beta().organization().claude_tag().slack_channels().delete(SlackChannelDeleteParams)` returns `BetaClaudeTagDeletedSlackChannel`, with `Deleted` placed after `ClaudeTag`. The webhook equivalent, `BetaDeletedOrganizationWebhookEndpoint`, puts `Deleted` right after `Beta`. The delete call sends `DELETE /v1/organizations/claude_tag/slack_channels/{id}`.

To see which channels exist before deleting, call `list(SlackChannelListParams)` on the same resource. It sends `GET /v1/organizations/claude_tag/slack_channels` and returns `Page<BetaClaudeTagSlackChannel>`.